**I accepted the Voyage AI offer on AWS Marketplace, picked a region, and now there's something called a "Product Arn" on screen. I assume that's the identifier I need for Boto3?**

Your assumption is correct. The Claude Cookbooks embeddings guide explains that after you select "Continue to configuration" and choose a region, AWS Marketplace presents a Product Arn. That value is the model package ARN, and it is required for creating a deployable model using Boto3. The guide tells you to copy the ARN that corresponds to the region you selected. Copying it finishes the subscription step for the Voyage model package, and the next step in the guide is deploying the package.